`registerCommandNetworkLists` is a `SandboxManager` method in Anthropic Sandbox Runtime (srt) that gives one wrapped command an allow list of its own, on top of the configured one. Its entries have limited power. A host that matches a configured `network.deniedDomains` entry stays denied even when the per-command list names it, and when `network.strictAllowlist` is in force the per-command list is ignored entirely.

```typescript
SandboxManager.registerCommandNetworkLists(commandId, {
  allowedDomains: ['registry.example.org', '*.cdn.example.org:443'],
})
```